The Netlify plugin in the Claude marketplace provides six tools. In the order that its listing shows them, they are:

- `netlify-coding-rules`
- `netlify-user-services`
- `netlify-deploy-services`
- `netlify-team-services`
- `netlify-project-services`
- `netlify-extension-services`

Every name starts with the prefix `netlify-`. Five of the six end in `-services`, while the first one, `netlify-coding-rules`, is the only exception to that pattern.